`retry-after` is the response header that sets the pause before the Anthropic TypeScript SDK makes its next attempt at a Claude API request. The SDK waits for as long as the header says. When the header gives it no delay to follow, the SDK falls back to a short exponential backoff, meaning a brief wait that grows from one retry to the next.